**`input_transformations` appeared twice in one stream. Why?**

*I use the `thinking-binding-controls-2026-08-01` beta header with Messages API streaming. I read the array at the start, then saw it again near the end of one response.*

A server-side fallback happened partway through that stream. Under the `thinking-binding-controls-2026-08-01` beta header, the `Message` object in the opening `message_start` event carries the `input_transformations` array. After a mid-stream server-side fallback, the final `message_delta` event carries the array a second time, and that copy holds the serving model's entries.

If your code reads the array only from `message_start`, it misses the serving model's entries in the fallback case, so check the last `message_delta` too.